**Two checks before giving Claude a browser**

Before planning an agent that clicks and types in webpages, confirm the API and the model. The request has to go through the Messages API, because Claude Managed Agents has no support for this capability. The model has to be one of a select group, such as Claude Opus 4.8 or Claude Sonnet 5.5. Those conditions define the availability of the browser use tool, `browser_toolset_20260801`.